**Decision guide: where a change belongs in the On-Call Kit**

Everything in Anthropic's On-Call Kit (anthropics/oncall-kit) is one of four kinds of content, and the kind determines who may change it.

| If you are changing… | It is a… | It lives in… | It is changed by… |
|---|---|---|---|
| How to investigate, report or hand off | Skill | `skills/` | humans via pull request; Claude proposes |
| Thresholds, routing or severity | Policy | `ONCALL.md` | humans only, via pull request |
| When and where Claude runs standing work | Routine (a scheduled instruction) | the Slack channel | anyone in the channel, by saying it there |
| The record of what happened | Memory | `lessons.md`, `paging-log.md`; Anthropic-side channel memory | Claude appends to the files directly; humans prune |

For unclear cases, the kit offers a rule of thumb. Whatever decides *when* or *where* is a routine. Whatever decides *how*, and that you would want reviewed before it changes, is a file. Paging thresholds count as policy, which puts them in git.

**Does the change name a specific tool?** Put the binding in `STACK.md`, the map from capabilities to connectors. A skill that names a tool is treated as a bug.

**Is it load-bearing?** Criteria, routing and lessons go in git, where they get reviewed. Channel memory, meaning the facts Claude retains between conversations in a channel, is convenient, but nobody reviews it, and files always outrank it.

**Does the file exist yet?** Several of these files are produced by setup and are not copied from the kit. Setup generates `STACK.md`, the standing policy `ONCALL.md`, the living incident log `lessons.md`, `paging-log.md` and `alert-coverage.md` at the repo root, and it also writes `eval/replay-results.md`.